**How review case timestamps are written**

A value such as `"2019-12-27T18:11:19.117Z"` is how the Claude API's beta List Review Cases endpoint expresses time on a compliance review case: as a string in date-time format, not as a number. A parser meets this form twice per case. The moment Anthropic sent the case about flagged messages is in `created_at`. The moment of the most recent change, whose largest value a sync stores between runs, is in `updated_at`.